The Slack plugin for Claude Cowork is put to use by first connecting a Slack workspace. After that step, users interact naturally with their channels and conversations. The plugin's marketplace listing states that authentication, permissions and Slack formatting are handled by the plugin automatically.